At a small manufacturer, three experienced data scientists are the only people who would use an analytics agent, and their lead doubts they need elaborate safeguards. Anthropic's data team allows for that. Its June 2026 article on self-service analytics with Claude says some of its processes may be overkill if a company doesn't produce much data, has only a few consumers of the output, or has a data model that is likely to remain simple. The audience matters as well. A system built for data scientists, who can recognize when an answer is incorrect, may tolerate more errors than one serving people with no familiarity with the underlying data model. The team also suggests considering how business complexity will change over time, so the lead should think about the future as well as today.